**Q: New admin here. Everyone who pings Claude in Slack gets "Claude Tag is unavailable because Routines aren't enabled for your organization. Admins can manage Routines at claude.ai → Admin settings → Capabilities → Remote sessions." What are Routines, and why is everybody blocked?**

"Routines" is the reply's name for scheduled tasks, and the matching control is your organization's **Scheduled tasks** switch. The message means one of two things: that switch is off, or a restriction on your organization blocks Claude Tag. The cause sits at the organization level, so it affects everyone. Anyone who mentions Claude in a channel or sends it a DM gets this same reply, and Claude does no work on the request.